**Reference card: who does each step when Sign in with Claude runs on a device**

A desktop, CLI or mobile app that waits for the result of Sign in with Claude (beta) finishes the sign-in on the device that began it. Two properties of the app shape the design: its client type and its kind. A public client has no client assertion, the short-lived JWT from your identity provider. A confidential client's device app doesn't hold that assertion.

| Task | Public client | Confidential client |
|---|---|---|
| Step 1: create and store `state`, `nonce` and the code verifier, then open the authorization URL in a browser | App | App, with the values in the URL |
| Receive the callback and check `state` and `iss` | App | App |
| Steps 3 to 5: exchange the code, validate the ID token, create or link the account | App | Back end |

The confidential client puts its values in the URL because a pushed authorization request needs the client assertion that the app lacks. After checking the callback, it sends four things to its back end: the code, the code verifier, the `nonce` and the redirect URI. The back end replies with your session in the response body and doesn't set it as a cookie.

The redirect URI depends on the kind of app rather than on the client type:

- **Desktop or CLI:** a local redirect URI is allowed.
- **Mobile:** the app can use its own HTTPS redirect URI that opens the app. That URI can open in a browser instead, and in that case the server at the URI has to discard the code and redirect to an error page.